A developer who writes instructions for Claude is reading examples to see how others prompt for a revision round when no reviewer has commented yet. He opens the canvas-design skill, which Anthropic publishes in the GitHub repository anthropics/skills for making posters and other static art, and finds a complaint already written into the file.

Under the heading "FINAL STEP", the skill tells Claude that the user has "ALREADY said" the work falls short. The quoted feedback begins "It isn't perfect enough." It goes on to say that the piece must be pristine, a masterpiece of craftsmanship, "as if it were about to be displayed in a museum."

These words belong to the skill's text and are marked IMPORTANT. They lead directly into the refinement pass, in which Claude goes back to its code and polishes the artwork it has already made.